`openWorldHint` is the MCP tool annotation that indicates a tool interacts with external entities. It is a boolean whose default is true. The annotation appears in the MCP Server Best Practices reference of Anthropic's mcp-builder skill as one of four values that help clients understand tool behavior. The same reference states that annotations are hints, not security guarantees, so `openWorldHint` should not be the sole basis for a client's security-critical decision.